**What Managed Agents security settings do not cover**

The security settings in Claude Managed Agents (beta) do not limit a key's permissions. Limit those at the service that issued the key. The settings also leave three other things unsecured: your custom tools, which run in your application; your MCP servers; and your self-hosted infrastructure. Settings such as limited networking, vault credentials and approvals therefore do not stand in for securing these components.